Get Activity Summaries (`GET /v1/organizations/analytics/summaries`) in the Claude API returns organization-wide activity summaries, one per day. It is available to Claude Enterprise organizations and requires an API key with the `read:analytics` scope. This curl request uses `-G` so that `starting_date` is passed as a query parameter, and it sends the key as a bearer token:

```bash
curl -G https://api.anthropic.com/v1/organizations/analytics/summaries \
    -H 'anthropic-version: 2026-10-21' \
    -H "Authorization: Bearer $ANTHROPIC_API_KEY" \
    -d 'starting_date=2026-09-01'
```